Sometimes an admin on a Claude Team or Enterprise plan wants Claude to stop signing members in to a particular connector and have users make their own connection to the service instead. If the connector runs on Claude-issued auth, the beta identity source within Enterprise-managed auth, the change takes place in the connector's own settings. The admin opens Managed authorization for that connector and chooses "Disable."